A genealogy research helper copies its model allowlist from its Claude API deployment into a new Claude Platform on AWS deployment. The allowlist decides when the app may turn effort down after the hard record-matching step is finished.

Two entries need to come out. The app uses per-message effort, which changes the level for later turns with a `system` message such as `{"role": "system", "content": [], "output_config": {"effort": "low"}}` plus the `mid-conversation-output-config-2026-07-01` beta header. On Claude Platform on AWS, the Messages API offers it in beta for eight models: Claude Fable 5.2, Fable 5.1, Opus 5.6, Opus 5.5, Opus 5, Sonnet 5.6, Sonnet 5.5 and Haiku 5.5. That is the Claude API's ten-model list without Claude Mythos 5.2 and Claude Mythos 5.1. A model that lacks support returns a 400 error.